**Change request: add risk detection email to a Kubernetes deployment of self-hosted Claude Managed Agents**

*Purpose.* Let the self-hosted Claude Managed Agents server email alerts when the daily risk detection check finds new high-risk sessions or when risk detection pauses an agent.

*Change.* Add these settings under `config` in the existing `server` block. A second block with the same name must not be created, because Helm keeps only the last one and shows no error.

```yaml
server:
  config:
    mail:
      host: smtp.example.com
      from: cma-server@example.com
      recipients:
        - alerts@example.com
        - platform-team@example.com
    console:
      url: https://cma.example.com
```

*Why a file and not environment variables.* Variables such as `CMA_MAIL__HOST` and `CMA_CONSOLE__URL` exist for every email setting, but on Kubernetes, as on Docker Compose, everything other than the password belongs in the settings file.

*Why the three `mail` values ship in one change.* `mail.host`, `mail.from` and `mail.recipients` form the smallest working set. Merging any `mail` setting other than the password while one of them is absent would keep the server from starting.

*Values to verify.*

- The sender in `mail.from` has no default and must be an address alone, without a display name.
- Each entry in `mail.recipients` follows the same format, and the list has no default. Both listed mailboxes will receive every alert.
- `console.url` has no path and uses `https`. A path would break the setting's rules, and so would plain `http`, since this host is neither `localhost` nor a loopback address.

*Out of scope.* This SMTP server needs no sign-in, so the change sets no username and no password.

*Risk.* Applying the change requires a server restart, and a restart fails a check that is running.